`vault_ids` is the field on session creation in Claude Managed Agents (beta) that links a session to a vault, the Anthropic-managed store that holds your credentials. It takes a list of vault IDs:

```
vault_ids: ["vlt_..."]
```

Once the vault is referenced this way, Anthropic handles the rest while the session runs. It substitutes the stored secrets at runtime, and it refreshes OAuth tokens automatically before they expire.